On-brand work needs the real logo files, color codes, approved fonts and layouts. Consistent technical documentation relies on notation guides and diagram templates, and contract work draws on clause libraries and approval checklists. In all these cases the output meets the standard only if Claude has the right materials at hand. Bundling such examples, templates, domain knowledge and assets into one reusable package is something Skills in Claude are well suited for.